A car-wash loyalty site has its login code half written, and the first constant is still a placeholder reading `TODO`. The developer wants customers to use their Claude accounts and doesn't know what identifies her site to Claude.

Sign in with Claude identifies an application by its client ID, and the ID exists only after you set up a sign-in app. That makes setup the first job, ahead of any code. Register the OAuth app, copy the ID from platform.claude.com, and put it in the back end's configuration. In Python:

```python
# Copy from platform.claude.com after you register your OAuth app.
CLIENT_ID = "clid_01ABcDeFgHiJkLmNoPqRsTuV"
```

The value above is an example, so replace it with your own. The code sends it as the `client_id` parameter of the authorization URL. Sign in with Claude is a Beta Service whose endpoints, parameters, and behavior can change.